# Troubleshooting: "Claude Code on <host> stopped before finishing"

**Applies to:** Claude Desktop SSH remote sessions on a Linux host where root has set an unattended time limit. That limit caps how long the host's remote server and its Claude Code engines run with no connection, and it needs Claude Desktop 6.6395.0 or later.

**Symptom.** A user returns to a remote session and sees `Claude Code on <host> stopped before finishing`. This message appears when the time limit ends a running turn.

**Does this host have a limit?** Check the top of the session. On a limited host it begins with a line like "This host stops Claude Code after 1 hour when no one is connected."

**Evidence on the host.** The remote server logs `nobody has used this helper` when the limit ends it. If the user has already reconnected, search `remote-server.log.old` for that line instead of `remote-server.log`.

**What is gone and what remains.** The turn is lost, together with its shell commands and background tasks. The conversation survives.

**Recovery.** The user selects **Try again** or sends a message. Claude Desktop can continue some interrupted turns by itself, in the session's permission mode and with nobody at the device, but it holds off and waits for the user when it knows that the time limit was the cause.

**"But the engine was busy."** Activity on the host doesn't hold off the limit. When the engine starts a turn on its own, as with a `/loop` task that comes due, the count neither pauses nor restarts. If that turn is still in progress at the limit, it ends along with the engine.